# Design note: where Claude Agent SDK transcripts live on a worker host

**Context.** A service runs agents with the Claude Agent SDK from several checkouts on one machine and later resumes sessions by ID. This note records how Claude Code lays out the session files, which hold each conversation's history, and what that means for the service.

**Root directory.** By default, transcripts are `.jsonl` files under `~/.claude/projects/<encoded-cwd>/`. Setting the `CLAUDE_CONFIG_DIR` environment variable moves the root to `$CLAUDE_CONFIG_DIR/projects/`. Any script that inspects transcripts must honor that variable.

**Folder per working directory.** The `<encoded-cwd>` part is derived from the absolute working directory, with `-` substituted for every character that is not a letter or digit.

| Working directory | Folder under `projects/` |
| :- | :- |
| `/Users/me/proj` | `-Users-me-proj` |
| `/srv/apps/billing_api` | `-srv-apps-billing-api` |

Very deep paths need special handling. Past 200 characters, Claude Code cuts the converted name and adds a hash, so the inspection script matches on the first 200 characters and does not expect an exact name.

**Choosing the folder name.** Setting `CLAUDE_CODE_PROJECT_DIR_NAME` alongside `CLAUDE_CONFIG_DIR` puts the files under that name in `projects/` in place of the encoded path. The minimum versions are v0.3.234 for the TypeScript Agent SDK and v0.2.140 for the Python Agent SDK.

**Resuming from another checkout.** The resuming process does not need to start in the directory that created the session, because Claude Code looks outside the current project directory for the ID. Two constraints remain. The file must still be on this machine. The bundled CLI must also be recent enough: before v2.1.223 the search was limited to the current project directory and its git worktrees, and SDK releases that ship an older CLI keep that behavior.